**Q: Two test images went to the Claude API, an 800x600 thumbnail and a huge camera photo. Boxes are perfect on the thumbnail and badly placed on the photo. Same prompt. Why?**

Size explains it. Claude's coordinates are pixel positions in the image it processes. Each model has a maximum long edge and a maximum number of visual tokens: 2576 px and 4784 on Claude 4.7 and later, 1568 px and 1568 on all other models. The thumbnail costs `ceil(800 / 28) * ceil(600 / 28)` = 638 tokens and is within both limits on any model, so it isn't resized and the boxes match directly. A photo over either limit is downscaled first, so its coordinates describe the smaller copy and need converting back to the original dimensions.